A `betaTool()` call in the Anthropic TypeScript SDK takes a `name`, a `description`, a JSON Schema under `inputSchema`, and an async `run` function. The result is a tool for the beta tool runner, which invokes `run` when Claude calls the tool. Keep in mind that the `input` Claude generates is not validated at runtime, so `run` must do any checking that the tool needs.

```typescript
import { betaTool } from "@anthropic-ai/sdk/helpers/beta/json-schema";

const calculateSumTool = betaTool({
  name: "calculate_sum",
  description: "Add two numbers together",
  inputSchema: {
    type: "object",
    properties: {
      a: { type: "number" },
      b: { type: "number" }
    },
    required: ["a", "b"]
  },
  run: async (input) => String(input.a + input.b)
});
```